The maintainer of an open-source file parser had a language model read his code for security flaws. He got a long list, but many items are bugs no attacker could ever trigger. He wants fewer of those.

Anthropic's May 27, 2026 guide "Using LLMs to secure source code" explains the cause. In static scanning, the model reads code and hypothesizes what might break, but it cannot test whether a path is reachable or whether a compensating control (another safeguard that blocks the problem) exists. It may therefore flag unexploitable code-correctness bugs that the owner doesn't care about.

The remedy Anthropic describes is a sandbox, an isolated environment that protects systems and also proves exploitability. According to Anthropic, when teams built one where the agent could compile code, run tests and detonate a proof of concept (a working demonstration of the exploit), non-exploitable findings dropped significantly.